**Update Bundle Repositories is all or nothing**

Update Bundle Repositories, in the Claude Tag API (beta, Claude Enterprise only), stores nothing if it refuses any entry. Two overlap rules can cause a refusal. The write access list can't hold both `owner/*`, which names every repository the GitHub App reaches in that organization, and a repository of the same owner. The read-only list can't name a repository that the write access list covers in the same request.

This body breaks the first rule:

```json
{"repositories": ["acme/*", "acme/api"]}
```